**Connected versus manual data in the financial-statements skill**

The financial-statements skill in Anthropic's finance plugin (in the knowledge-work-plugins repository on GitHub) starts its workflow by gathering financial data. That first step has two paths, depending on whether an ERP (enterprise resource planning system) or a data warehouse is connected. The skill calls these tools `~~erp` and `~~data warehouse`.

| | Tool connected | No data source connected |
|---|---|---|
| How data arrives | Claude is told to pull it | Claude suggests connecting a tool, or pasting trial balance data, uploading a spreadsheet or providing income statement data |
| Current period | Trial balance or income statement data for the specified period | Revenue and expense data by account or category |
| Comparison data | Prior period, prior year, budget/forecast | Prior period, prior year and/or budget |
| Additional input | Account hierarchy and groupings for presentation | Any known adjustments or reclassifications |

On the manual path, Claude is instructed to prompt the user for the items in the last three rows.

Both paths lead to the same second step, generating the income statement. Its template has six columns: Current Period, Prior Period, Variance ($), Variance (%), Budget Amount and Budget Var ($). Figures are stated in thousands unless otherwise noted. Two of those columns hold budget information, which matches the budget data collected on either path.

Variance analysis is the third step. There the instructions have Claude go through each line item, calculate the variances and flag those that are material. The skill does not provide financial advice, and its statements should be reviewed by qualified financial professionals before they are used in reporting or filings.